Agent Skills on Claude Platform take the form of a folder structure, and the file format they use is `SKILL.md`. Someone authoring a skill therefore works with two things: how the folder is laid out and how `SKILL.md` is written. Skills also have their own loading behavior, and a separate Skills API at `/v1/skills` is available for them.